**Exit code `130` and `interrupted` (MCP Inspector load test)**

Exit code `130`, with envelope `code` `interrupted`, is what an MCP Inspector load run returns after a first Ctrl+C or SIGTERM. On that signal the Inspector starts no new calls, lets the in-flight ones finish, and prints the summary of what completed with `stoppedEarly.reason` set to `interrupted`. No threshold is checked. Pressing Ctrl+C a second time exits `130` immediately.